A tester for a fitness-coaching app wants to see what the coaching agent has written down about a practice account, and how one note looked last week. The developer has been pasting exports into a chat, assuming that direct access would also allow edits.

Read-only access already exists. In Claude Models on Google Cloud (Anthropic managed), the agent's notes are memories inside a memory store, and one IAM permission, `memoryStores.get`, covers the store, its memories and its version history:

```
GET /v1/memory_stores/{memory_store_id}
GET /v1/memory_stores/{memory_store_id}/memories
GET /v1/memory_stores/{memory_store_id}/memories/{memory_id}
GET /v1/memory_stores/{memory_store_id}/memory_versions
GET /v1/memory_stores/{memory_store_id}/memory_versions/{memory_version_id}
```

The Claude Viewer role, `roles/claude.viewer`, includes this permission, so granting it on the Google Cloud project lets the tester read current memories and earlier versions without changing them. Anyone else who holds Viewer can read the same content. The User and Admin roles include the permission too.